The data protection measures in Anthropic's clinical-trial-protocol skill (anthropics/healthcare repository) begin with a unique subject identification number for each participant, such as "001-001". The study database holds no names, addresses, medical record numbers or dates of birth, and it records only age. Electronic data sit on password-protected, encrypted servers, and physical records are kept in locked filing cabinets. The site master log, which links subject IDs to identities, is stored separately in a locked location. Routine transmissions to the sponsor are encrypted and carry no Protected Health Information (PHI). Identifiable data, for example for serious adverse event reporting, go by secure methods.